`plugin_installation_preference_updated` is the Activity Feed event that names the actor behind a change to a plugin installation setting, the rule for who can use an organization-owned plugin in a Claude Enterprise organization. The setting object returned by the Plugins API stores no actor of its own. The change also does not alter the plugin's `updated_at`, so the Activity Feed is where it is recorded and where the actor can be found.